Jonas did the setup he expected to need. His hospitality group installed the Claude app for its entire Slack organization, and the enable switch on the **General** tab of the **Slack** page is on. Still, Claude refuses to reply in an events channel shared between headquarters, whose workspace is paired to the group's Claude organization, and a hotel's workspace that isn't paired to any.

The setting to look at is Claude Tag's guest access, **How should Claude work in channels with guests**, found on the **Advanced** tab of pages under **Claude's access > Channels**. In an Enterprise Grid channel shared with an unpaired workspace, where guest access is at its default **Restrict**, the guest check runs first and can refuse the reply. One example is when the app hasn't been added to the unpaired workspace, so Jonas checks whether the hotel's workspace has it.